**Leaving a `for await` loop early with the Claude Code SDK**

JavaScript/TypeScript code that exited a `for await` loop with `break`, or that relied on `await using`, got automatic cleanup in the Claude Code 2.1.101 release of April 10, 2026. In both cases the subprocess and the temp files were cleaned up. The SDK function improved in this way was `query()`.